**Q: If I delete an agent proxy profile, its stored credentials stick around so I can reuse them elsewhere, right?**

They don't. Deleting a Claude Code agent proxy profile removes its policy from everything it was bound to, and it also deletes the credentials attached to it. Credentials hold the secrets that the agent proxy injects into requests from Claude Code sessions to approved external services.

The Compliance API records the deletion as a `ccr_agent_proxy_profile_deleted` activity. Each credential deleted with the profile additionally emits its own `ccr_agent_proxy_credential_deleted` activity, up to 100 per profile deletion. For a profile with more credentials than that, the individual activities won't cover them all. None are emitted when `deleted_credentials_unknown` is true, which means the number of deleted credentials could not be determined.